Because Claude displays the webhook token for a manually created GitLab webhook only once, an admin of a Team or Enterprise plugin marketplace can end up without it. The fix under the beta GitLab support is to obtain a fresh token, which makes the old one stop working. Doing so takes two clicks, first "Remove webhook" and then "Enable webhook," both reached by opening "Configure webhook" from the marketplace's menu.